**Reusing SDK stream machinery for MCP event push**

SDK authors who already handle `subscriptions/listen` in the Model Context Protocol (MCP) can reuse that machinery for pushed events. The pattern is the same: expect a confirmation at the start, find `io.modelcontextprotocol/subscriptionId` on each notification, and treat an empty result as a graceful close. The request designed to behave this way is `events/stream`, which SEP-3415, the Events extension proposal dated 2026-10-05, defines as a dedicated long-lived request for each push subscription.